**Controlling what members can do with plugins and skills**

Whether members of a Claude Team or Enterprise organization may create and add their own plugins and skills, share them with one another, or publish them to the organization is decided by switches. An Owner who wants to turn plugins and skills off for everyone, or to enable Skill and plugin security scanning, uses switches in the same place. All of them are on the Policy tab of Organization settings > Plugins & skills.